Building a topic cluster, creating a pillar page, launching a link-building campaign and overhauling site structure take more effort and drive long-term growth, so they are planned for the quarter as Strategic Investments. Fixing title tags or broken links and adding meta descriptions or alt text take under 2 hours with immediate impact, so they are done this week as Quick Wins. This two-way split organizes the action plan of `/seo-audit`, the search engine optimization skill in Anthropic's marketing plugin.